**Following the user's deck specification exactly**

If a user lists 7 competitors, all 7 appear in the deck, and a 2015-2025 series includes every year. A title given as "Overview and Competitive Scope" is not swapped for "FY2024 Competitive Landscape". Ratios written as "surpasses DoorDash 4:1, Lyft 8:1" stay that way and do not become "7.6x Lyft". A request for an "embedded chart" is met with an actual chart object carrying data labels, since a formatted table does not qualify. These examples illustrate the prompt-fidelity standard in Anthropic's `competitive-analysis` skill, found in the anthropics/financial-services repository.